**The Android Lifecycle of a Zoom Meeting SDK App**

The Zoom plugin is a Claude plugin for planning, building and debugging Zoom integrations, kept in the partner-built folder of Anthropic's knowledge-work-plugins repository on GitHub. One of its Meeting SDK references, titled "Android Lifecycle Workflow", describes the life of an Android meeting app as a core sequence of six steps.

The sequence opens with app boot and a permissions precheck. At this point the app checks the camera, microphone and notification permissions, as needed. Only afterward does the second step run, in which the SDK is initialized through an `InitSDK`-style flow in the Android layer.

Third comes authentication for SDK access. The guide names two routes for it: non-login/API user paths, or a signed flow. Its position in the order is fixed between two neighbors, since it follows initialization and precedes the fourth step, the request to join or start a meeting.

Once that request has been made, the app moves to the fifth step, in-meeting event handling. The events in question concern audio, video, chat, share, BO and recording, where those are enabled. The sixth and last step is to leave or end the meeting and then release and clean up.

Read as a whole, the first three steps prepare the app before any meeting is requested, the fourth asks for the meeting, the fifth covers the time spent inside it, and the sixth closes it down.